Enterprise Frontier Safeguards (EFS) for customer traffic (beta) requires a customer who holds their own key and bucket to be eligible. That is true whether or not the offering is promptable, that is, whether or not end users can send Claude open-ended prompts and get open-ended output. The company serving Claude works in a set order. It onboards the customer up to Anthropic's approval, then sets up the customer's bucket and key.